An HR coordinator at a university receives a short message: "Who approves my equipment order, and what's the process?" It is signed with only a first name. Before replying, the coordinator needs the documented process, the identity of the sender, and the list of departments that might be involved.

With the Risotto plugin from the Claude marketplace, four tools cover these lookups. `search_knowledge` searches the knowledge base, where the coordinator can look for the written process. `find_users` looks up users, and `get_user_profile` retrieves a user's profile once the right person is identified. `list_departments` lists the departments. The plugin's listing describes these abilities as searching your knowledge base and looking up users "directly from your AI workflow," so the coordinator can gather the answer and the people details from Claude.